A craft brewery's batch-logging conventions are written up in a folder on a developer's laptop, and he wonders what to type into the agent definition so that the agent can find them. A folder name is not what the definition asks for.

With Claude Managed Agents (beta), company-authored expertise becomes a custom skill, and using one has two stages. First he creates the skill by uploading its directory, which contains `SKILL.md`, to his workspace. The creation call returns an identifier of the form `skill_*`. Second, when creating the agent, he puts that identifier in the `skills` array with `type` set to `custom`:

```json
{
  "type": "custom",
  "skill_id": "skill_01AbCdEfGhIjKlMnOpQrStUv",
  "version": "latest"
}
```

Only custom skills need the upload stage, since Anthropic's pre-built skills are available in every workspace already. On Amazon Bedrock the process differs: agents there get skills from folders, without the Skills API.